**Q: With label blocking on, what exactly gets checked, and what slips through?**

With `sensitivityLabels` (Purview labels to block) set on the `microsoft365` entry in `managedMcpServers`, the Microsoft 365 connector in Claude Desktop on 3P (third-party) checks files by extension, and email with its attachments by the email's label. Word, Excel, PowerPoint and PDF attachments are also checked by their own label, except .doc, .xls and .ppt attachments. OneNote, Loop and Whiteboard items are refused. It does not check new files, new email, calendar events, Teams messages, site pages or meeting transcripts, nor files in a folder that is moved, copied or deleted. Search can still show a blocked file's name or an email's headers until Microsoft indexes the label.